**Q: I have a Managed Agents session running on the Claude API and need to hand it a file. Which endpoint do I call?**

Call Add Session Resource, a beta endpoint of the Claude API: `POST /v1/sessions/{session_id}/resources`. The `session_id` in the URL is a string path parameter, and it determines which session receives the new resource. If your session's ID is stored in `$SESSION_ID`, the full address on the Claude API is:

```
POST https://api.anthropic.com/v1/sessions/$SESSION_ID/resources
```

The session is chosen by the path. The JSON body describes what you're attaching: the `file_id` of a file you uploaded earlier, `type` set to `"file"`, and optionally a `mount_path` for where the file appears in the container.